A streamed Claude Messages API response can go quiet partway through, just after Claude has sent out a URL it wants to read. That gap is expected when the request includes the `web_fetch` tool: it is the time during which the page or PDF is retrieved. The fetch call comes before the pause and the fetched result comes after it, both as ordinary events in the stream.